# How to prepare an AWS role for Claude Tag

Claude Tag's federated agent access lets Claude, working in a Slack channel under your organization's agent identity, exchange an identity token for a session on an AWS IAM role. Four checks cover the AWS side of the setup.

**1. Choose a role in the commercial partition.** The **Role ARN** field takes an IAM role written in this form:

```
arn:aws:iam::<account>:role/<name>
```

Roles in AWS GovCloud and AWS China aren't supported. Each role can be connected only once in your organization, so a role that already has a connection can't be given a second one.

**2. Write the trust policy with two conditions.** The token's audience is `sts.amazonaws.com`, and every organization's tokens carry that same value. A check on the audience therefore doesn't distinguish your organization from any other. Condition the trust policy on the token's `sub` (subject) claim as well as on the audience.

**3. List the hosts.** Every entry in **Allowed AWS hosts** has to end in `.amazonaws.com`. A single service endpoint such as `s3.us-east-1.amazonaws.com` is valid, and so is the wildcard `*.amazonaws.com`. A host under any other domain doesn't qualify.

**4. Skip the session-duration change.** A role session lasts 1 hour. The token exchange never asks AWS for more time, so increasing the role's maximum session duration has no effect on the sessions that Claude gets.

Federated connections need an Anthropic-hosted environment and don't work in a self-hosted one. They also aren't available in one-to-one direct messages from members who have connected a Claude account.